A beekeeping co-op generates its monthly bulletin with an unattended Claude API loop, and the drafts keep ballooning. Nobody is waiting and the loop always ends. The trouble is length, so tokens are the unit to limit.

Claude Platform has two token limits with different scopes:

- `max_tokens` is the stop. The API enforces it on one response, and the model cannot see it. With thinking on, it covers thinking and tool calls as well as text, so a low value can end a request before any answer is written.
- A task budget is the signal. It is one allowance counted across the whole loop, the model sees it counting down, and nothing enforces it.

The developer uses both, keeps `max_tokens` as a backstop above what healthy replies need, and checks the eval, because a budget that is too tight can make the model stop early or scale the task down.